**Code review: a chat loop on the Claude API that keeps restarting its prompt cache**

The reviewed change adds three behaviors to a long-running assistant that relies on prompt caching. When the user switches modes, it rewrites the `system` field. When a question looks hard, it raises the top-level effort setting. To control length, it drops the oldest messages on the client before every call.

**General comment.** Changing the model, the tools or a request setting can restart the prompt cache, and so can editing anything already sent. The loop should keep its configuration steady and treat history as append-only: new content goes at the end, and earlier content is left alone. All three behaviors break that rule.

**Rewriting `system`.** This edits content that earlier calls already sent. Append a mid-conversation system message carrying the new instructions, and leave `system` as it was.

**Raising top-level effort.** This alters a request setting partway through the conversation. Per-message effort is the append-only form, so please use it in place of the top-level change.

**Trimming on every turn.** Removing old messages on the client each turn restarts the cache each turn. If the history has to get smaller, use context editing, which clears older content on the server, or server-side compaction, which summarizes it. Either one restarts the cache only at the moments when it clears or summarizes.

**Before merging.** A reading of the revised code, including this review, does not establish that the cache is being hit. Run the loop and attach the usage data showing cache reads.